**Which switch findings call for a code fix?**

After a harness moves a conversation from Claude Fable 5.1 to another model, not every finding points to faulty code. Reasoning left out because the new model cannot read the `thinking` blocks (`model_binding_mismatch`) follows from where the request was routed, and the product owner decides whether to accept it. A finding that arises because the switch made the harness alter earlier content, for example by rebuilding the history, is a real harness bug. Preserved thinking reports that case as an ordinary prefix break with the switch as its trigger.